**Scanning all external plugins, or only the changed ones**

A full sweep of every external entry in a plugin marketplace is requested with one input:

```yaml
scan-all-external: true
```

Otherwise only external entries that differ from `base-ref` are reviewed. Either way, the review reads each plugin's files straight from git objects, with no checkout, after the pinned SHA has been fetched into an isolated temporary directory. The fetch follows the SSRF allowlist, quoting and `--` discipline used by validate-plugins. These are the first two steps of scan-plugins, a GitHub Action in anthropics/claude-plugins-community.